**Q: The result message is the last thing the Claude Agent SDK sends, so I `break` out of my loop as soon as it arrives. Any downside?**

Yes: the result isn't always last. `ResultMessage` marks the end of the agent loop, but the Claude Agent SDK can still yield a small number of trailing system events after it, `prompt_suggestion` being one example. Handle the result when it shows up and let the stream run to completion instead of breaking early. In Python:

```python
import asyncio
from claude_agent_sdk import query, ResultMessage


async def main():
    async for message in query(prompt="Summarize this project"):
        if isinstance(message, ResultMessage):
            print(message.subtype)  # no break here


asyncio.run(main())
```

The same applies to `for await` loops in TypeScript. In real code, also wrap the loop in error handling, since a single-shot `query()` raises after yielding an error result.